**Q: When does xlsx-author apply?**

It applies when two conditions hold together. First, the agent is running headless, which the skill labels "managed-agent / CMA mode," meaning a managed-agent session with no Office app open. Second, the agent needs to deliver an Excel workbook as a file artifact, a saved `.xlsx` file, rather than by editing a live workbook through the `mcp__office__excel_*` tools. The skill belongs to the earnings-reviewer plugin in Anthropic's financial-services GitHub repository, whose agents can be installed as Claude Cowork plugins or deployed through the Claude Managed Agents API. The xlsx-author skill serves the managed-agent route, where the deliverable is a file on disk.